An orchard cooperative's agent already lists cold-storage tools from an internal server, and now a long-running Python process has to answer those calls. In Claude Managed Agents (beta), that process is `EnvironmentWorker`, the SDK's self-hosted sandbox worker.

It reads two environment variables, converts the Model Context Protocol (MCP) tools, and runs. Below, `mcp_session` is the open MCP session, `listed` is its `list_tools()` result, and `client` is `AsyncAnthropic(auth_token=environment_key)`.

```python
environment_key = os.environ["ANTHROPIC_ENVIRONMENT_KEY"]
environment_id = os.environ["ANTHROPIC_ENVIRONMENT_ID"]
# ...open mcp_session and client, then list the tools...
mcp_tools = [async_mcp_tool(tool, mcp_session) for tool in listed.tools]
await EnvironmentWorker(
    client,
    environment_id=environment_id,
    environment_key=environment_key,
    workdir="/workspace",
    tools=lambda env: [*beta_agent_toolset_20260401(env), *mcp_tools],
).run()
```

The `tools` factory returns the built-in toolset together with the wrapped tools. The `workdir` directory, `/workspace` here, must already exist when the worker starts.